**Q: I've got a screenshot saved as image.png and want Claude to look at it. What do I have to do to the file in Python before it can go in the request?**

Read it as bytes and turn those bytes into a base64 string. Open the file in binary mode with `"rb"`, encode the contents with `base64.standard_b64encode`, and call `.decode("utf-8")` so that the result is a string:

```python
import base64

with open("image.png", "rb") as f:
    image_data = base64.standard_b64encode(f.read()).decode("utf-8")

image_block = {
    "type": "image",
    "source": {"type": "base64", "media_type": "image/png", "data": image_data}
}
```

The `image_data` string fills the `data` field of a base64 image block in the Claude Messages API. With the Anthropic Python SDK, that block then goes into the user message's `content` list along with a text block carrying your question.